**Troubleshooting: "I can't find the feedback setting in Claude Console"**

*Symptom.* Someone in a Claude Console organization wants to control whether members can send thumbs up / thumbs down feedback to Anthropic, but cannot locate the setting.

*Check 1: the page.* The switch is on the page named Data retention, which is easy to overlook when scanning for the word "feedback." Go directly to platform.claude.com/settings/privacy, the address of the Data retention page.

*Check 2: the heading.* Once on the Data retention page, look for Usage data and feedback. The feedback switch for the Console organization is found there.

*Check 3: the role.* Managing members' ability to submit feedback is something an Admin of the Claude Console account does. If the person searching is not an Admin, the next step is to ask an Admin to make the change.

*Resolution.* An Admin opens the Data retention page, finds Usage data and feedback, and toggles the feedback switch on or off.

*Related question: "What exactly does this switch cover?"* It governs the thumbs up / thumbs down feedback that members of the organization submit, and Anthropic is where that feedback goes.

*Related question: "Where can I read how that feedback is handled?"* Anthropic's Privacy Center covers the collection, use, and storage of feedback data in the article "How long do you store my organization's data?"